A medical writer planning a drug trial's outputs asks how to show the side effects that make people quit treatment early, and the serious ones that arise during treatment. Section 9.4.4, Safety Analyses, of the FDA clinical protocol template gives the format. The template is an asset of the clinical-trial-protocol skill in Anthropic's anthropics/healthcare repository.

Two groups of adverse events (AEs) should be presented either in a table or in a listing: AEs leading to premature discontinuation from the study intervention, and serious treatment-emergent AEs. The template accepts either form. It also says the information in Section 9.4.4 should be consistent with Section 8.2, Safety and Other Assessments. The writer states in the protocol which form each group will take, then reads Section 8.2 alongside the safety analysis text to confirm they agree.